Lucas runs an agent in which Claude downloads invoices through a browser and then opens them with a second tool on the same machine. He has been pasting the saved location into free text and wonders whether there is a proper field for it.

There is one in the Claude Messages API. A `download_completed` entry, placed in the `state_changes` array of the `browser_state` block within a `tool_result`, has a `download_id` and a `url`, plus two optional fields. `size_bytes` is the completed download's size. `path` says where the executor saved the file on the executor's own filesystem. The `path` is included only when another tool in the same environment can read the file at that path. Lucas's setup meets that condition; in an environment where no other tool can read the file, he omits it.

```json
{
  "type": "download_completed",
  "download_id": "dl-inv-42",
  "url": "https://example.com/invoice-42.pdf",
  "path": "/downloads/invoice-42.pdf",
  "size_bytes": 84213
}
```